**My first user interview is coming up and I have no idea how to pace it. How does the user-research skill in Anthropic's Design plugin lay out an interview guide?**

The user-research skill, in the Design plugin of Anthropic's knowledge-work-plugins repository, divides the guide into five timed parts:

1. **Warm-up** (5 min): build rapport and explain the session.
2. **Context** (10 min): understand the participant's current workflow.
3. **Deep dive** (20 min): explore the specific topic.
4. **Reaction** (10 min): show concepts or prototypes.
5. **Wrap-up** (5 min): ask whether anything was missed, and thank the participant.

Added together, the parts come to 50 minutes. The deep dive takes the largest share, and concepts or prototypes appear in the fourth part, after the workflow and the topic have been discussed.